**Q: Homebrew says there's no cask called `claude-code`. Has Claude Code been removed from brew?**

The message `Cask 'claude-code' is unavailable: No Cask with this name exists` is fixed on your side by updating Homebrew. A cask is Homebrew's package format for applications.

A similar-looking error needs a different response. `Cask 'claude-code@latest' is not installed` names a cask you don't have on your machine. The two messages mention two cask names, `claude-code` and `claude-code@latest`, and the fix for the second error is to upgrade the Claude Code cask that you actually installed.